**Measuring approval-gate hooks**

The "Hooks as approval gates" play in Anthropic's AI-native SDLC playbook (August 21, 2026) has one leading and one lagging indicator for its hooks, the scripts that run before Claude acts. The leading indicator is time spent waiting on each approval gate. The playbook says this wait is visible per gate because every hook decision is written to the OpenTelemetry export with a timestamp and an allow or block verdict. The lagging indicator is gate violations reaching production before and after hooks, taken from the incident tracker.